**Design note: preserved thinking in a service that spans platforms**

*Context.* One service calls Claude through several platforms and replays `thinking` blocks. Models with preserved thinking check each block against the conversation sent with it. Several details of that check vary by platform, so the migration plan records a platform and a model for each code path.

*Passing betas.* The possible targets are the Claude API, Claude Platform on AWS, Amazon Bedrock, Google Cloud Vertex AI and Microsoft Foundry. Those that offer the preserved-thinking betas use identical beta names but accept them in different ways. The mechanism is confirmed per platform from its availability information and its own documentation.

*Enforcement on Bedrock and Vertex AI.* For Claude Fable 5.1, Claude Opus 5.5, Claude Sonnet 5.5 and Claude Haiku 5.5 with `prefix_mismatch_behavior` unset, a date matters. Accounts and projects that first used Claude there on or after August 31, 2026 get the 400 for a failed check. Earlier ones might get it or might not, so an older account is no assurance of error-free responses. Account age gives no exemption on Claude Fable 5.2, Claude Mythos 5.2 or the 5.6 models, where the check is enforced for every account.

*Traffic that cannot be replayed on Claude Fable 5.2.* A request with the `computer_20251124` tool returns a 400 from that model everywhere except Amazon Bedrock. An advisor other than `claude-fable-5-2` or `claude-mythos-5-2` also returns a 400. Captured requests of either kind cannot be converted for replay. The plan measures them on their current model, if that model runs the check.